The `medium` effort level sits below the default for Claude Sonnet 5.5, which is `high`. On Anthropic's internal agentic-coding benchmark of 370 repository tasks, with one attempt per task on September 24, 2026, Claude Sonnet 5.5 at `medium` cost $0.16 USD per attempt and scored 62.7%. Compared with the same model at `high`, the score fell by about 15 points and the cost per attempt came to about 48%.